**Asking Google Drive what changed since last time**

To learn which modifications happened in Google Drive after a known point, a client sends the cursor it holds for that point and receives the changes that followed. The cursor cannot be left out: it travels in `pageToken`, a parameter that the Drive API v3 reference in the `anthropics/claude-tag-plugins` google-drive plugin lists as required. The endpoint that takes this token and returns the later changes is `GET /changes`.

```bash
curl -sS -H "Authorization: Bearer ${GOOGLE_ACCESS_TOKEN}" \
  "https://www.googleapis.com/drive/v3/changes?pageToken=${CURSOR}"
```